**Reconnecting a dropped Zoom RTMS WebSocket**

After an unplanned disconnect, the partner-built Zoom plugin's RTMS manual WebSocket example (anthropics/knowledge-work-plugins) waits one second before reconnecting, and each further close doubles the wait up to 30 seconds. Close code 1000 signals an intentional shutdown, so nothing is retried in that case. Errors get a log line and no reconnect call of their own, because the close that follows triggers the reconnection. This is exponential backoff, held in a variable that starts as `let retryDelay = 1000;` and grows with `retryDelay = Math.min(retryDelay * 2, 30000);`.

```javascript
ws.on('error', (error) => {
  console.error('WebSocket error:', error);
  // Connection will close, triggering reconnection
});
```